One morning a plant manager sees a total that looks off and needs to know whether the data cleanup merged some records on purpose or something broke. The second of two hard rules in the join-keys reference of the Claude for Manufacturing plugin's `data-consolidate` skill exists for this moment: every normalization applied is logged and reportable. A normalization is a rule that reshapes identifiers for matching, such as trimming spaces or collapsing punctuation. The data quality report names each rule that fired, how many records it touched, and an example of the before and after. The reference explains that "a silent normalization is indistinguishable from a bug," and that the first time a total looks wrong, this log is the only way to tell the two apart.